**Why an MCP Inspector flag can work in one mode and not another**

When an option is accepted in one mode of the MCP (Model Context Protocol) Inspector and unrecognized in another, the cause is how arguments are routed. The Inspector has three clients (web, CLI, and TUI), and flags belong to whichever client defines them. `--method`, for instance, exists in the CLI alone. The command you type, `mcp-inspector`, is only a launcher that keeps its own flags and forwards the rest of the command line to the selected client.